To show that an export of compliance data ran to completion, record five values for each run: the starting cursor, the `last_id` where the traversal ended, the exported record count, the run timestamp, and the final page's `request-id`. Logging these falls to the client because Claude's Compliance API list endpoints supply no server-side total to compare against. Their responses carry no `total_count` field, and they include no checksum either.